At a media analytics firm that reaches Claude through Google Cloud (Anthropic managed), a DevOps engineer named Diego is asked to get a new workspace's traces into the team's collector. He signs in with gcloud every day and wants to use those credentials.

The beta endpoint Add a Telemetry Destination Workspace fits: it puts one workspace on the list of a telemetry destination, the target that receives spans. On Google Cloud (Anthropic managed), the request goes to `claude.googleapis.com` under his project, has no body, and carries a gcloud access token as the bearer token:

```bash
curl https://claude.googleapis.com/v1/projects/$ANTHROPIC_GOOGLE_CLOUD_PROJECT/locations/global/claudeOrganization/invoke/v1/organizations/telemetry_destinations/$DESTINATION_ID/workspaces/$WORKSPACE_ID \
    -X POST \
    -H 'Content-Length: 0' \
    -H 'anthropic-version: 2026-10-21' \
    -H "Authorization: Bearer $(gcloud auth application-default print-access-token)"
```

His destination has an `include` list, so the workspace's spans start going there. An `exclude` list would stop them.